**An organization that can't combine chat and Cowork**

Putting chat and Claude Cowork into a single conversation, known as the unified Claude experience, is possible on Team and Enterprise plans where **Chat and Cowork unified** is turned on. One kind of organization can't have it enabled at all: an organization that uses zero data retention, abbreviated ZDR. Users without the unified experience work with chat and Cowork as separate options.